**Our sandboxes each run a single session and then get destroyed. If a worker is killed in one, is there anything to tidy up?**

Nothing, in your setup. With Claude Managed Agents (beta) self-hosted workers, a kill before teardown leaves the memory store's directory behind under `/mnt/memory/`, but a sandbox that serves one session and is then discarded needs no cleanup.

The answer changes if you ever move to a long-lived host. There, remove the leftover store directory under `/mnt/memory/` before the next session that attaches that same store. Otherwise the worker finds the path occupied and logs `something already exists at the memory store's path`. On both kinds of host, the kill still costs you any memory edits that had not synced.